A reviewer has been named for a port operator's internal crane-maintenance chatbot, and she asks where her cases will show up. The developer checks the workspace and finds one storage setting reading **Not copied to your storage**.

That setting is **Safety Case and Transcript storage**, part of Enterprise Frontier Safeguards (EFS), a beta on Claude Platform. It decides where Anthropic sends Transcripts and Safety Cases for your team to read. Left at **Not copied to your storage**, Safety Cases reach the team only if the organization has access to the Safety Cases API. Since EFS always has Anthropic Human Review off, the organization is responsible for reviewing them.

If the port operator lacks that API access, an Organization Admin opens the Data retention page in the Claude Console, switches to the workspace, and selects a bucket for the setting. Doing so after initial setup is allowed.